**Q: In a CMake build of a Zoom Meeting SDK app, how do the SDK DLLs and config.json end up beside the executable?**

The CMake template in the Meeting SDK Windows reference of the partner-built Zoom plugin for Claude (in Anthropic's knowledge-work-plugins repository) handles them with two different commands:

```cmake
add_custom_command(TARGET YourApp POST_BUILD
    COMMAND ${CMAKE_COMMAND} -E copy_directory
    "${CMAKE_SOURCE_DIR}/SDK/x64/bin"
    $<TARGET_FILE_DIR:YourApp>
)

configure_file(
    ${CMAKE_SOURCE_DIR}/config.json
    ${CMAKE_SOURCE_DIR}/bin/config.json
    COPYONLY
)
```

The `POST_BUILD` custom command copies the `SDK/x64/bin` directory, with the SDK DLLs, to `$<TARGET_FILE_DIR:YourApp>`. The `configure_file` call with `COPYONLY` copies config.json into `bin`, which the template also sets as its runtime output directory.